To give only certain groups access, an Enterprise admin first uses a role carrying the Claude Science permission to scope the product, and then enables the capability. On a Team plan, the admin turns it on under capabilities settings. Both happen in the same admin console used for the rest of the plan, since that console governs Claude Science too. The identity and access controls in Team and Enterprise plans are SAML-based SSO, SCIM user provisioning, role-based access controls, and plugin and skill marketplaces managed by admins.